**A revoked OAuth connection in our compliance feed has `reason: "superseded"` and names one of our employees as the actor. She swears she never revoked anything. Is the log wrong?**

The log and your employee can both be right. On a `platform_oauth_connection_revoked` activity from the Claude API's `GET /v1/compliance/activities` endpoint, `superseded` means a member approved the same OAuth app again, and that newer approval ended the older connection (the consent given to the app). The `actor` is the member who gave the newer approval, which is why her name shows up. Had she revoked the connection directly, the record would carry no `reason` at all, and the `actor` would identify her as the person who revoked it.